**Upgrade checklist: moving a Claude Desktop fleet from a July 2026 build to v1.26832.0**

This upgrade crosses two releases that changed Claude Desktop managed configuration, v1.25927.0 (2026-08-04) and v1.26832.0 (2026-08-06). Configuration reaches the app from MDM (plist or registry), from a local configuration file, or remotely from a bootstrap server, and some keys gained new delivery channels.

- [ ] **Review keys that gained MDM and local-file support.** As of v1.25927.0, `claudeAiImport`, `deploymentDisplayName`, and `deploymentDisplaySubtitle` accepted values from MDM and a local configuration file as well as from a bootstrap server.

- [ ] **Review keys that a bootstrap server could newly deliver.** The same release opened that channel to the following:
  - General: `disableDeepLinkRegistration`, `microsoftAuthBroker`, `userContentRendererUrl`
  - Foundry: `inferenceFoundryTenantId`, `inferenceFoundryClientId`
  - Bedrock: `inferenceBedrockProfile`, `inferenceBedrockAwsDir`, `inferenceBedrockAwsCliPath`
  - Vertex: `inferenceVertexCredentialsFile`
  - Credential helper: `inferenceCredentialHelper`, along with its TTL, timeout, and silent-refresh keys

- [ ] **Plan for the consent prompt.** Of those bootstrap-delivered keys, the ones that name a local executable went through the `trustBootstrapLocalExec` consent prompt. That key was renamed `trustBootstrapDelivery` in v1.26832.0, and the earlier name was still accepted.

- [ ] **Search profiles for `enduserAttribution`.** Release v1.25927.0 corrected the spelling to `endUserAttribution`. A profile with the lowercase "u" was still accepted, though it recorded a configuration warning.

- [ ] **Mark read-only folders.** Version v1.26832.0 added the enum subfield `allowedWorkspaceFolders[].mode`. The value `ro` makes a folder read-only in Cowork. In Code, the enforcement covers file tools only.